# Comparing the three tiers of the Meeting Prep Agent template

Anthropic's anthropics/financial-services repository on GitHub includes a Claude Managed Agent template called the Meeting Prep Agent, which prepares briefing packs for client meetings. The template regards two kinds of input as untrusted: documents that clients provide and inbound emails. Its work is divided among three tiers, and the tiers differ in what they may read, which tools they hold and which connectors to outside systems they have.

| Tier | Touches untrusted documents? | Tools | Connectors |
|---|---|---|---|
| `profiler` | No | `Read`, `Grep` | CRM, CapIQ (read-only) |
| `news-reader` | Yes | `Read`, `Grep` only | None |
| `pack-writer` (Write-holder) | No | `Read`, `Write`, `Edit` | None |

**`profiler` and `news-reader`.** Both tiers have the same two tools, `Read` and `Grep`. They differ on the other two columns: `profiler` has connectors and stays away from untrusted documents, while `news-reader` handles untrusted documents and has no connectors.

**`news-reader` and `pack-writer`.** Neither of these has a connector. The `news-reader` tier lacks `Write` and `Edit`, which `pack-writer` holds, and this is why `pack-writer` is labelled the Write-holder. Its output is the file `./out/briefing-<client>.pptx`, and it never opens client-provided content directly.

**`profiler` and `pack-writer`.** Both are kept from untrusted documents, and `Read` is the one tool that they share. The `profiler` tier adds `Grep`, whereas `pack-writer` adds `Write` and `Edit`.

Each of the three capabilities belongs to exactly one tier: connectors to `profiler`, contact with untrusted documents to `news-reader`, and writing to `pack-writer`.